A junior analyst is building a multi-slide company profile for a pitch book and wants real charts in the deck, not pasted pictures. The fsi-strip-profile skill, part of the investment-banking plugin in Anthropic's anthropics/financial-services GitHub repository, addresses this with three PptxGenJS code examples: a horizontal bar chart, a pie chart and a line chart. PptxGenJS is the JavaScript library the skill uses to create slides. For multi-slide profiles the skill calls for 2-3 actual charts and forbids placeholder divs or static images.

All three examples share one call shape:

```javascript
slide.addChart(pptx.charts.TYPE, [{ name, labels, values }], options)
```

Here `TYPE` stands for `BAR`, `PIE` or `LINE`, giving `pptx.charts.BAR`, `pptx.charts.PIE` or `pptx.charts.LINE`. The examples are filled with sample data, such as revenue by region, product mix and a revenue trend.